**Generating a thin HTTP client by hand. What's the full list of store-level memory endpoints in Claude Managed Agents?**

The Memory Stores API, which manages the workspace-scoped containers of persistent agent memory, has six operations:

| Operation | Request |
| --- | --- |
| CreateMemoryStore | `POST /v1/memory_stores` |
| ListMemoryStores | `GET /v1/memory_stores` |
| GetMemoryStore | `GET /v1/memory_stores/{memory_store_id}` |
| UpdateMemoryStore | `POST /v1/memory_stores/{memory_store_id}` |
| DeleteMemoryStore | `DELETE /v1/memory_stores/{memory_store_id}` |
| ArchiveMemoryStore | `POST /v1/memory_stores/{memory_store_id}/archive` |

Updating uses `POST` on the store's own URL, and archiving cannot be undone. Because you are bypassing the SDK, send the beta header yourself: `anthropic-beta: agent-memory-2026-07-22`. Don't add `managed-agents-2026-04-01` alongside it, as sending both headers on a memory store request returns a 400. Every request also needs an `anthropic-version` header and an API key.